"What am I actually signing up for?" asks Tomás, a marketing manager invited to be his department's go-to person for Claude. The role is the champion, and Claude Academy's rollout playbook spells out its duties.

Tomás builds 2–3 starter skills for his team; a skill is a set of instructions telling Claude how to do a specific task. He helps colleagues audit their workflows and come up with use case ideas, and he runs a skills workshop for them. In the champions channel he reports what is working and what is not.

He also owns and maintains the department's plugins, which package skills and connectors, and he identifies when a sub-team needs its own plugin, as with Marketing versus Demand Gen. Once a quarter he does a curation review of the department's skills.